**From a meeting recap to a meeting change**

Some Zoom conversations open with a question about what a meeting contained, or a request for a recap, and only later turn to changing the meeting itself. For that sequence the Zoom plugin for Claude, in `partner-built/zoom-plugin` of `anthropics/knowledge-work-plugins`, prescribes an order: begin with Zoom MCP, "then hand off to REST only if the next action becomes a deterministic resource-management step." The move to the Zoom REST API is therefore conditional. The plugin's `zoom-mcp` skill calls this approach the Hybrid Pattern.